**Handling `max_tokens` and `refusal` in an async tool loop**

Both `max_tokens` and `refusal` belong to the group of Claude Messages API stop reasons that end an async tool loop early. An async tool loop is application code that runs slow tools in the background and sends their results late. These two values are examples, not the full list, and the application needs handling for such stop reasons. The Python program in Anthropic's async tool loop tutorial reports one case with this line:

```text
Claude stopped early: max_tokens
```

The fix there is to raise the `max_tokens` value in the loop and run the program again.